**Adding, reading and changing a telemetry destination**

A new telemetry destination for an organization comes from a POST to /v1/organizations/telemetry_destinations. An existing one is addressed at /v1/organizations/telemetry_destinations/{destination_id}, where GET reads it and POST changes it. All three operations hand back a `BetaTelemetryDestination` in Anthropic's Python SDK. Their beta methods are `create(**params)`, `retrieve(destination_id)` and `update(destination_id, **params)` on `client.beta.organization.telemetry_destinations`. Below, `client` is the SDK client, and the two dictionaries hold request parameters.

```python
destinations = client.beta.organization.telemetry_destinations
destinations.create(**create_params)
destinations.retrieve(destination_id)
destinations.update(destination_id, **update_params)
```